Before pointing an agent at a chip vendor's SDK bundle, a drone maker's engineer skims the bundle's `CLAUDE.md`. It is three lines long, one of which is `@docs/setup.md`, and he calls it harmless.

That short line deserves a closer look. In a Claude Managed Agents (beta) cloud environment, the `read` tool can load `CLAUDE.md` and `AGENTS.md` files as instructions, and any file they reference with `@` and a path loads too. The chain continues up to five references deep, so `docs/setup.md` can bring in another file, which can bring in another.

References are not confined to the bundle's folder. One can point anywhere in the sandbox, as `@/etc/hosts` does. A review therefore has to follow every reference, and the bundle counts as untrusted input because people outside the team wrote it. Only disabling `read` stops the loading.